Lucia runs a two-person translation business and plans to try a different AI service for a month. She has started writing down her style preferences and client terminology by hand so that she won't have to rebuild them from scratch.

Exporting her Claude memory saves that effort. Lucia is on the legacy memory experience, which shows a Generate memory from chat history setting in the updated Settings layout, or Memory in Settings > Capabilities in the older one. In a chat, she asks Claude, "Write out your memories of me verbatim, exactly as they appear in your memory." She then copies the result and pastes it into a local file on her computer. That file can serve as a backup of her Claude memory, and it is also the way to carry the memory over to the other AI service.